**Q: Which project management tools does Anthropic's Operations plugin cover? Half our company is on Jira and the other half is on ClickUp.**

Both are named, though in different roles. The Operations plugin in the knowledge-work-plugins repository calls this category "project tracker" and refers to it in plugin files with the placeholder `~~project tracker`, meaning whichever tracker the user connects. Two servers are included: Asana and Atlassian (Jira). Three products are listed as other options: Linear, monday.com and ClickUp. So your Jira users are covered by an included server, while ClickUp is an alternative to connect through its own MCP server, the connector that links a tool to the plugin. Any MCP server in the project tracker category works.